**Briefing: Preparing Denial and Pend Letter Templates**

*Scope.* This briefing is for payer staff who write custom notification letter templates for the Prior Authorization Review skill, a Claude Code skill in the anthropics/healthcare repository. Templates contain placeholders, which are bracketed names that the skill replaces automatically.

*Denial letters.* One placeholder is reserved for denials: `[DENIAL_REASONS]`, which the skill fills with a formatted list of specific denial reasons and their explanations. The skill's template guide advises authors to make sure that required regulatory disclosures are present, and it names appeal rights for denials as an example.

*Pend letters.* Two placeholders are reserved for pend letters. `[DOC_REQUESTS]` produces a formatted list of required documentation. `[RESPONSE_DEADLINE]` states, as MM/DD/YYYY, the date by which the information must be submitted.

*Codes, policy and dates.* Both letter types can also use the placeholders common to all letters. Procedure codes (CPT/HCPCS) go in `[CPT_CODES]` and diagnosis codes go in `[ICD10_CODES]`, each as a comma-separated list. The coverage policy appears through `[POLICY_ID]`, its identifier, and `[POLICY_TITLE]`, its title. The current date in `[DATE]` and the date of birth in `[DOB]` follow MM/DD/YYYY.

*Payer types and letterhead.* The guide suggests creating separate templates for Medicare, Commercial and Medicaid, and swapping the placeholder letterhead for the organization's own.